`prefix_mismatch_behavior: "drop_block"` suits production traffic on the Claude API that keeps turns after a compaction block (beta headers `compact-2026-09-04` and `thinking-binding-controls-2026-08-01`). Requests to a model with preserved thinking, such as Claude Fable 5.1, succeed even if a condition for kept thinking is unmet, for instance a changed `tools` list. The response's `input_transformations` lists every dropped block with `reason: "prefix_binding_mismatch"`. Where an entry's `path` lies in a kept turn, a condition failed for the thinking in that turn.